Kepler is a startup founded in 2025 by Vinoo Ganesh, its CEO, and John McRaven, its CTO. The company built deterministic infrastructure that serves as a trust and verification layer for AI in financial services. Its technology stack consists of AWS, Rust, Python and containers for orchestration. Anthropic published a profile of Kepler on April 30, 2026, as part of the series "How startups build with Claude," under the title "How Kepler built verifiable AI for financial services with Claude."